The `creating-financial-models` skill in Anthropic's claude-cookbooks repository lists seven required inputs for a discounted cash flow (DCF) analysis:

- historical financial statements covering 3-5 years
- revenue growth assumptions
- operating margin projections
- capital expenditure forecasts
- working capital requirements
- a terminal growth rate or an exit multiple
- discount rate components, namely the risk-free rate, beta and the market premium